A museum's cataloguing agent searched through hundreds of text files overnight, and no approval prompt reached the curator's screen. The developer wants to confirm from the event log that those searches were checked at all.

With the `auto` permission policy in Claude Managed Agents, the server evaluates each tool call, and a call it determines safe runs without reaching your client for approval. The `agent.tool_use` event records this with the following fields:

```json
{
  "evaluated_permission": "allow",
  "evaluation": { "type": "auto", "evaluated_permission": { "type": "allow" } }
}
```

The top-level `"allow"` is the outcome. `evaluation.type` of `auto` shows that the server made the decision, and the nested `allow` is its determination that the call was safe, so it ran. An event with `{"type": "always_allow"}` would instead mean the resolved policy itself allowed the call. Custom tools differ: on `agent.custom_tool_use`, `"allow"` leaves the call for your application to run.